At a library's book-recommendation kiosk, a patron types a follow-up while the agent is still busy, and the network hiccups. The kiosk catches up by reading past events and remembering every ID it finds. Afterwards the follow-up never shows as picked up, although the agent answers it.

The catch-up step recorded too much. In Claude Managed Agents, the history from `events.list()` can include events whose `processed_at` timestamp is still empty because they are queued. The live stream sends such an event once it is processed. If its ID is already in the seen set, the duplicate check throws that delivery away.

The TypeScript fix is to skip queued events before marking anything seen:

```ts
for await (const event of client.beta.sessions.events.list(session.id)) {
  if (!event.processed_at) continue
  seenEventIds.add(event.id)
  handle(event)
}
```

Open the stream before this loop, so that it buffers server-side while the history is read.